**Own bucket and key** describes an Enterprise Frontier Safeguards (EFS) setup in which a customer supplies its own storage bucket and its own key. On Claude Platform on AWS and Claude Models on Google Cloud (Anthropic managed), the company offering EFS gets the instructions for this from its Anthropic account team. That request comes first, and the customer creates neither the bucket, the key nor anything else until the steps are in hand.